Three tool calls in one assistant turn from Claude produce three results but only one reply message. A manual Go loop appends each result to a `[]anthropic.ContentBlockParamUnion` and waits until the turn's calls are all handled before it touches the history. The results then go out under the user role. The Claude Go SDK expression that packs them together is `anthropic.NewUserMessage(toolResults...)`, which works because the function is variadic.